An outcome, the rubric-graded goal in Claude Managed Agents (beta), can still belong in a workflow that handles many incoming requests. The test is applied to the individual request. One that turns into a deliverable of its own, such as a PR for each issue, gets a `user.define_outcome` event in its session. One that results only in a reply or a short answer gets no outcome.